A pass rate of 63% against one of 91% to 93% separates two Haiku generations on Anthropic's internal agent benchmark, 79 scripted tasks executed as Claude Managed Agents sessions. The lower figure belongs to Claude Haiku 4.5 and comes from one run. The higher range belongs to Claude Haiku 5.5 at `medium` effort and covers three runs. These numbers describe each model as Claude Managed Agents serves it, and they are not an equal-settings comparison: thinking was left to the service's own settings for each model.